# Comparison: assembling text, tool input and thinking from a Claude stream

Every `content_block_delta` event from the Claude Messages API names a block by `index` and carries a `delta` with its own `type`. What the receiver does with the payload depends on that type.

**Text can be shown as it comes.** A `text` block grows through `text_delta` pieces, which need not line up with word boundaries:

```sse
event: content_block_delta
data: {"type": "content_block_delta","index": 0,"delta": {"type": "text_delta", "text": "ello frien"}}
```

**Tool input needs parsing.** A `tool_use` block receives `input_json_delta` deltas that update its `input` field. Each `partial_json` value, such as `"{\"location\": \"San Fra"`, is a partial JSON string, while the finished `tool_use.input` is always an object. Three routes lead from the strings to the object:

- Collect the strings and parse them when `content_block_stop` arrives.
- Use a library with partial JSON parsing, such as Pydantic.
- Use the SDK's streaming helpers. The Python and TypeScript SDKs additionally offer the parsed `input` while it is still streaming.

**Thinking uses two delta types.** When a response streams with thinking, `thinking_delta` events deliver the text of the block's `thinking` field. A `signature_delta` follows right before `content_block_stop`, and the API verifies the block's integrity with its `signature`.

| Block | Delta type | Payload key |
|---|---|---|
| `text` | `text_delta` | `text` |
| `tool_use` | `input_json_delta` | `partial_json` |
| thinking | `thinking_delta` | `thinking` |
| thinking | `signature_delta` | `signature` |